**Q: I'm new to running a Claude Enterprise rollout. Why give everyone the general tools but keep something like Claude Code from most groups? Wouldn't more access mean more value?**

Most members find their first value in the general-purpose surfaces (a surface is a place where people use Claude), so granting those widely already serves the bulk of your organization. Specialized surfaces can bring setup work along with them. Claude Code, for instance, runs inside your engineering environment and needs a boundary configuration defining which files, commands and network destinations it can reach. Holding a specialized surface back from groups that would never use it spares your organization from configuring those boundaries for nobody's benefit.